**Decision guide: which classic Zoom scope reads team chat channels?**

Zoom's classic OAuth scopes, as cataloged in the Zoom plugin of Anthropic's knowledge-work-plugins repository, offer three read permissions in the `chat_channel` family. Each scope comes with a list of associated APIs, so the choice follows from the calls that an app makes.

*If the app only needs to see who belongs to a mention group,* the narrowest fit is `chat_channel:read:member` ("View team chat channels as a member"). List the members of a mention group is its one associated API.

*If the app works with the current user's channels,* look at `chat_channel:read` ("View current user's team chat channels"). It has seven APIs: Get a channel, List channel members, List channel administrators, List the members of a mention group, List channel mention groups, List user's channels, and Search user's or account's channels.

*If the app needs a view across all users,* consider `chat_channel:read:admin` ("View all users' team chat channels"). Four of its APIs are missing from `chat_channel:read`: List channel activity logs, List channel members (Groups), List account's public channels, and Get retention policy of a channel. The admin scope is not a full superset, however, because it does not list List the members of a mention group.

*If the app deals with a channel's retention policy,* an admin scope is the only listed route in this family. Get retention policy of a channel appears under `chat_channel:read:admin` and `chat_channel:write:admin` and under no other `chat_channel` scope. Update retention policy of a channel appears only under `chat_channel:write:admin`, so none of the three read scopes lists it.